Claude Platform on AWS and Amazon Bedrock are the two AWS routes to Claude Fable 5.2, and they identify the model differently. Claude Platform on AWS takes the plain model ID:

```python
model = "claude-fable-5-2"
```

Amazon Bedrock serves Claude Fable 5.2 on the `bedrock-runtime` endpoint only. Requests there name the model with an inference profile ID, such as `global.anthropic.claude-fable-5-2`.